`agent_toolset_20260401` is the toolset type listed in the `tools` argument of a Claude Managed Agents (beta) agent. Its `default_config` can set `permission_policy` to `{"type": "auto"}`, and its `configs` list enables individual tools by name. For a research agent that needs the web, the Python configuration below turns on `web_fetch` and `web_search` explicitly.

```python
tools=[{"type": "agent_toolset_20260401",
        "default_config": {"permission_policy": {"type": "auto"}},
        "configs": [{"name": "web_fetch", "enabled": True},
                    {"name": "web_search", "enabled": True}]}]
```